Filesystem-based Skills are how Claude Code handles custom Agent Skills, and this differs from the Claude API. On the API, a custom Skill is uploaded through the `/v1/skills` endpoints before a request can list it in `container.skills`. Claude Code skips that step entirely: a directory containing `SKILL.md`, saved in `~/.claude/skills/` or `.claude/skills/`, is discovered and used automatically.